# Comparing Grant Channels in the grant-rfp-writer Skill

The grant-rfp-writer skill belongs to Anthropic's Small Business plugin (repository anthropics/knowledge-work-plugins on GitHub). Its reference file `opportunity_sources.md` maps where contract and grant opportunities are posted and how to cut a daily feed down to a short reading list. On the grant side it compares five channels.

| Channel | What it offers | The skill's assessment |
|---|---|---|
| Grants.gov | Federal discretionary grants | Filter by eligibility category, CFDA or Assistance Listing number, and agency |
| Agency grant pages and forecasts | Many agencies publish a forecast months before the notice | The lead time is worth more than anything else on the list |
| Foundation directories | Candid and equivalents | Public foundation 990s are the highest-signal free research in the nonprofit space |
| State and municipal portals | Smaller, less competitive opportunities | Frequently a better fit for a small organization than federal money |
| Corporate and community foundations | Local giving programs | Often driven by relationships rather than competition |

Two of these rankings come with reasons. Agency forecasts rate highest because advance notice is, in the skill's words, "the only way to prepare rather than react." Foundation 990s rate highly as research because they are public and show exactly whom a foundation funded, for how much, and for what purpose.

The channels also differ in how money is won. State and municipal portals draw less competition and frequently suit a small organization better than federal funding. With corporate and community foundations, the local programs are often relationship-driven rather than competitive.